A freelance developer finishes rebuilding a sample support system as one agent and then opens the reference solution. His design does not match it file for file, and he worries that he failed the exercise.

The answer key of the support-desk example in anthropics/single-agent-loop-kit addresses this directly. The example starts in `app/` as a router plus six subagents for the made-up company Tamberwick Home, and `single_loop/` holds the same agent as a single loop. The key describes `single_loop/` as one end state that follows its verdicts, and adds: "Yours can differ and still be right if the eval holds."

His test, then, is the eval rather than the resemblance. The key names `evals/golden.jsonl`, which grades task completion end to end, as the main metric, and `evals/run_eval.py` is the runner.